Google Cloud credentials authenticate every way of managing telemetry destinations on Claude Models on Google Cloud (Anthropic managed): the SDK, the `ant` CLI and direct HTTP requests. A destination is the OTLP endpoint that receives OpenTelemetry spans. CLI users should not run `ant auth login`, and should clear other CLI credentials, including `--profile` and `ANTHROPIC_API_KEY`. For HTTP requests, cURL for example, use the base URL for organization-level routes. That URL ends in `/claudeOrganization/invoke`.